**Platform Zero Data Retention terms: when to ask your account team first**

The Platform Zero Data Retention terms, accepted in the Verification Portal by companies offering zero data retention (ZDR) to their own customers on Claude Platform, sometimes call for a conversation with your Anthropic account team before you continue. Ask if you accepted ZDR terms earlier or have only non-promptable offerings, because you might not need these terms. Also ask if the portal offers to link your organization to another one, as you can't undo a link yourself.